Cowork in the cloud produces sessions that search can't look inside when a Claude Enterprise organization uses a customer-managed encryption key (CMEK). The sessions have no search index, and that includes cloud runs of scheduled tasks. A query is compared with session titles only, so text that appears in the body of a session but not in its title doesn't produce a match.